Who spoke, what was said, when, whether it is final, and which message it is: a Windows app using Zoom Video SDK live transcription can read all five from one object, as documented in the Zoom plugin. The speaker comes from `getSpeaker()` as an `IZoomVideoSDKUser*`. The words and the unique ID come from `getMessageContent()` and `getMessageID()`, each a `const zchar_t*`. The time is an `unsigned long long` from `getTimeStamp()`, and interim or final status is a `ZoomVideoSDKLiveTranscriptionOperationType` from `getMessageType()`. The object is an `ILiveTranscriptionMessageInfo`, which arrives through this delegate callback:

```cpp
void onLiveTranscriptionMsgInfoReceived(ILiveTranscriptionMessageInfo* info) override
```